**Minimal Python setup for running an eval against Claude?**

What do I install and import before writing the eval?

You need the `anthropic` Python package, a client, and a model name. The Claude Cookbook recipe "Building evals" (March 3, 2024) starts this way:

```python
%pip install anthropic
from anthropic import Anthropic

client = Anthropic()
MODEL_NAME = "claude-opus-4-8"
```

The first line installs the package, and the import brings in the `Anthropic` class. Calling `Anthropic()` creates the client that later sends the eval prompts. The `MODEL_NAME` constant holds the model being evaluated, `claude-opus-4-8` here, and the recipe passes it to `client.messages.create` as `model=MODEL_NAME` when it collects completions.